**Q: I'm parsing browser tool calls from the Claude Messages API. What fields do those blocks share, and how do I tell who actually made the call?**

Check the `caller` field. Its type is `ToolUseCaller`, and it says which party invoked the tool call: the model directly, or a server tool on the model's behalf.

Browser tool use blocks such as `BrowserCloseTabToolUseBlock` and `BrowserDoubleClickToolUseBlock` share this set of fields:

- `type` is `"tool_use"`.
- `id` is a string matching `^[a-zA-Z0-9_-]+$`.
- `caller` is the `ToolUseCaller` described above.
- `input` holds the tool's own input object, such as `BrowserCloseTabInput` or `BrowserDoubleClickInput`.
- `name` is the tool's name, such as `"close_tab"` or `"double_click"`.
- `toolset_name` is `"browser"`.